Setting `limit=1` on `GET /v1/user_profiles/eligibility_lists`, the Claude API's beta List Eligibility Lists endpoint, returns only the newest version of the eligibility list that `policy` names, since versions come back newest first. Compare that version's `id` with the `id` of the version you hold. Every version of a list gets a new `id`, so a different value means the newest version has changed. The endpoint is open only to platforms that Anthropic has approved.

```bash
curl -G https://api.anthropic.com/v1/user_profiles/eligibility_lists \
    -H 'anthropic-version: 2026-10-21' \
    -H 'anthropic-beta: platform-efs-attestation-2026-11-05' \
    -H "Authorization: Bearer $ANTHROPIC_API_KEY" \
    -d 'policy=efs_edc_20261119' \
    -d 'limit=1'
```